A birdwatching journal app needs short summaries of each day's sightings, and its developer is unsure what string names Claude Opus 5.6 when calling Amazon Bedrock's `bedrock-runtime` endpoint.

Bedrock expects an inference profile ID, which has three parts: a routing prefix, a period, and the base model ID. Joining the prefix `global` to the base ID `anthropic.claude-opus-5-6` gives:

```text
global.anthropic.claude-opus-5-6
```

The profile's full ARN works wherever the short ID does. Its shape is:

```text
arn:aws:bedrock:{region}:{account-id}:inference-profile/{inference-profile-id}
```

The last segment is the same prefixed ID shown above. Before the first call, the developer should also check data retention: Claude Opus 5.6 is a Covered Model, one that requires 30-day retention unless the account qualifies for zero data retention.